**Update User and Remove User**

Update User and Remove User appear in the Claude API beta reference as two operations on the same path, told apart by HTTP method. Update User is a `POST` that updates a member's organization role. Remove User is a `DELETE` that removes the member from the organization. In each case `{user_id}` identifies the member being acted on.

```
POST   /v1/organizations/users/{user_id}
DELETE /v1/organizations/users/{user_id}
```